Drawing video frames with GDI, DirectX or OpenGL in an app built on the Zoom Video SDK for Windows means receiving them as YUV420 and converting them to RGB first. That work goes in an override of `onRawDataFrameReceived(YUVRawDataI420* data)`, inside a subclass of `IZoomVideoSDKRawDataPipeDelegate`. An instance of the subclass, here `myRenderer`, is then subscribed:

```cpp
IZoomVideoSDKRawDataPipe* pipe = user->GetVideoPipe();
pipe->subscribe(ZoomVideoSDKResolution_720P, myRenderer);
```

Rendering is the app's job under this approach, which the partner-built Zoom plugin in anthropics/knowledge-work-plugins names the Raw Data Pipe.